**Three kinds of exchange between an MCP client and server**

A client may need a single answer, may have to supply extra input before a server can finish, or may want an ongoing stream of change notifications. The Model Context Protocol (MCP) specification, revision 2026-07-28, covers these cases by combining JSON-RPC requests, responses, and notifications in three ways: Request and Response, Multi Round-Trip Requests, and Subscribe and Notify, in that order. The specification calls these compositions the message patterns of the core protocol.